**No identity provider on the host: what changes**

Programmatic access, the recommended way to deploy a Claude Platform MCP tunnel (research preview), is closed to a host with nothing that issues OIDC tokens. A cloud VM metadata server or SPIFFE would qualify as such a provider. Lacking one, the operator fetches the tunnel token in the Claude Console and produces the CA and the server certificate personally. The CA then has to be registered in the Console too, and `openssl` at version 1.1.1 or newer must be installed. This set of steps is the manual path.